**Matching `mcp_servers[].url` to a vault credential**

`mcp_servers[].url` gives the address of an MCP server in a Claude Managed Agents (beta) agent definition, and it is matched against the `mcp_server_url` of a vault credential. If MCP calls fail to authenticate once the server is declared, confirm that the two refer to the same server. Normalization runs on both URLs beforehand: scheme and host are lowercased, and default ports and trailing slashes are stripped. Host casing, a default port or a trailing slash is therefore harmless. A different path, subdomain or non-default port prevents the match.